**`POST /api/v1/events` (Datadog API)**

`POST /api/v1/events` posts an event to Datadog, and only the `DD-API-KEY` header is required for authentication. The datadog-api skill in Anthropic's claude-tag-plugins repository gives the body shape as:

```
{"title","text","tags":[],"alert_type":"info"|"warning"|"error"|"success","priority":"normal"|"low","aggregation_key","source_type_name","date_happened":<unix_s>}
```

`alert_type` has four options and `priority` has two. The `date_happened` value is expressed in Unix seconds.